`POST /v1/memory_stores/{memory_store_id}/archive` is a one-way action in Claude Managed Agents (beta): it archives a memory store (persistent memory scoped to a workspace), and no unarchive operation exists. After the call, named ArchiveMemoryStore, new sessions can't attach the store and nothing can be written to it. Reads through the API, deletes and redaction continue to work.

```http
POST /v1/memory_stores/{memory_store_id}/archive
anthropic-beta: agent-memory-2026-07-22
```